Whether a user receives anything from a Claude Security scan that cannot be continued depends on `votes.json`. Its presence in `runDir`, the run directory, means earlier runs are recorded; Claude then carries out the scan recipe's Delivery for that directory and passes on the render's line about the candidates that were left. In its absence, Claude points to the report directory and states that no report is in it. Either way Claude explains why the scan cannot go on. The Claude Code plugin's `continue-scan.md` recipe calls this ending "No way on".